No amount of work on a tool or memory store will register in an eval that doesn't measure it. A developer about to hill-climb a Claude-powered app, editing and re-running round after round, can detect this problem with a single experiment. Turn the mechanism off, run the eval again, and compare against the baseline. A barely changed score is the warning sign. The requirement being tested is that the mechanism must actually drive the score, one criterion for selecting an eval to climb on.